**Worked example: "What should I wear in Austin today?"**

This Python script runs a full agent loop on the Claude API with `claude-sonnet-5` and a fake weather tool. The `tools` entry gives Claude a name, a description and a JSON schema for the inputs, and `run_tool` is a hardcoded lookup.

```python
import anthropic

client = anthropic.Anthropic()

tools = [{
    "name": "get_weather",
    "description": "Get the current weather for a city.",
    "input_schema": {
        "type": "object",
        "properties": {
            "city": {"type": "string", "description": "The city to get weather for"}
        },
        "required": ["city"],
    },
}]

def run_tool(name, tool_input):
    if name == "get_weather":
        return f"Weather in {tool_input['city']}: 95F, sunny"
    raise ValueError(f"Unknown tool: {name}")

messages = [{"role": "user", "content": "What should I wear in Austin today?"}]

while True:
    response = client.messages.create(
        model="claude-sonnet-5", max_tokens=1024, tools=tools, messages=messages
    )
    if response.stop_reason == "end_turn":
        for block in response.content:
            if block.type == "text":
                print(block.text)
        break
    elif response.stop_reason == "tool_use":
        tool_results = []
        for block in response.content:
            if block.type == "tool_use":
                result = run_tool(block.name, block.input)
                tool_results.append(
                    {"type": "tool_result", "tool_use_id": block.id, "content": result}
                )
        messages.append({"role": "assistant", "content": response.content})
        messages.append({"role": "user", "content": tool_results})
    else:
        print(f"Stopped early: {response.stop_reason}")
        break
```

**Turn one.** The script sends the question with the tool available. Because `claude-sonnet-5` cannot know today's weather on its own, it requests `get_weather` for Austin and the response stops with `tool_use`. The script executes the tool, gets "Weather in Austin: 95F, sunny", adds the result to `messages`, and repeats.

**Turn two.** With the conditions in hand, `claude-sonnet-5` recommends something light and breathable. The stop reason is `end_turn`, so the script prints the text and breaks.

The total is two API calls, one tool execution and one final answer. The `else` branch goes unused in this run. It ends the loop on any other stop reason, such as `max_tokens` or `refusal`, since only `tool_use` justifies another iteration.